A middle-school teacher named Devon wants a sample story to read aloud in class. He sends Claude this prompt several times and cannot work out why no two results resemble each other:

```
Write a short story about a character who discovers a hidden talent
```

The cause is the vagueness of the prompt. It permits Claude to head in countless directions. The story could run 200 words or 2,000. Its cast could be one character or five. The discovery could involve any sort of talent in any sort of scenario. Each of those stories satisfies the request as Devon wrote it.

The fix is to be specific. Devon should settle the open questions himself and write them into the prompt as guidelines, such as a length that fits his reading slot and the number of characters he wants, so Claude has a clearer target.